Developers who want hard limits on subagent delegation by Claude Opus 5, in place of prompt guidance, get them when the harness is Claude Code or the Claude Agent SDK. Depth is limited through the `CLAUDE_CODE_MAX_SUBAGENT_SPAWN_DEPTH` environment variable, concurrency through `CLAUDE_CODE_MAX_CONCURRENT_SUBAGENTS`, and spending through the SDK option `max_budget_usd` (TypeScript code uses `maxBudgetUsd`). An upgrade may be needed first: these deterministic caps are missing from older releases of Claude Code. Bring both Claude Code and any pinned SDK up to date ahead of switching to Claude Opus 5.